**Architecture memo: running one Claude assistant across several clouds**

**To:** platform team
**Re:** what preserved thinking means for our multi-cloud plan

*Availability is not a constraint.* Preserved thinking, which decides whether Claude can use thinking blocks resent from previous turns, is stable on Microsoft Foundry, Claude Models on Google Cloud (Google managed and Anthropic managed alike), Amazon Bedrock and its bedrock-runtime variant, Claude Platform on AWS, and the Claude API. The models covered are `claude-haiku-5-5`, `claude-sonnet-5-5`, `claude-sonnet-5-6`, `claude-opus-5-5`, `claude-opus-5-6`, `claude-fable-5-1`, `claude-fable-5-2`, `claude-mythos-5-1` and `claude-mythos-5-2`.

*Moving a conversation needs no special client logic.* A change of account or cloud platform works the way a change of model does: the full history keeps going out.

*Reasoning may not travel with it.* Blocks from Claude Haiku 5.5, Sonnet 5.5, Sonnet 5.6, Opus 5.6, Fable 5.2 and Mythos 5.2 are usable only in the account where they were produced or a linked account, and what counts as our account depends on the platform. In other accounts they are dropped, unbilled, without failing the request. Blocks from an account that isn't in good standing can be dropped too.

*Agent tooling differs.* Claude Code and the Claude Agent SDK can answer with a 403 error when the conversation belongs to another organization.

*Not every switch will be ours.* Routers, server-side fallbacks and fallbacks after a refusal can all change the model, and another provider's model can handle a turn. The client should still send the whole conversation. Turns that contain a `fallback` block are the special case, with their own rule for which blocks to omit, so the client needs a code path for them.